A platform engineer runs a nightly job that applies her company's list of disallowed Claude integrations. Her script keeps a local file of the ones it has already handled, because she worried that sending the same instruction twice would fail or overwrite something.

That bookkeeping is unnecessary with the Set Connector Request Block endpoint of the Claude API. A Connector Request Block stops an organization's members from asking for one directory connector. When such a block is already present, calling `POST /v1/organizations/connector_request_blocks/{directory_connector_id}` again leaves the existing block as it is and returns it, so the job can send the whole list every night.

The endpoint only accepts connectors that the connector directory lists and shows to the organization, and any other returns `404`. It is part of the Connectors API, in beta for Claude Enterprise organizations only and unavailable with HIPAA readiness enabled.